A school district's new technology coordinator inherits the job of managing who can reach the district's Claude organization from a phone. She needs to know where that control lives and where to read about what it cannot do.

On Claude Team and Enterprise plans, the control is under Organization settings > Capabilities > Claude mobile apps. The Claude changelog of Dec 9, 2026 says the setting is still in that location after it was extended to cover claude.ai in phone and tablet browsers, push notifications to the mobile apps, and Claude Duet voice calls. She opens Organization settings, goes to Capabilities, and finds Claude mobile apps there. For her second question, the changelog points to the Help Center, which lists the current limitations.